The approval service that a game studio's tools programmer wrote runs on port 8000 and answers her own test calls. She now wants proof that Anthropic can reach it and read its answer. Her studio is a Claude Enterprise organization, so it can use Inference hooks, where Anthropic posts each governed request to the customer's AI security server and receives an allow or deny verdict.

The first round trip takes two steps. She exposes the server at a public `https://` URL, for example behind a TLS-terminating reverse proxy on a host the studio controls. A reverse-tunnel service is not an option. Then an administrator sets that URL as the endpoint and runs **Test connection**. The result reports the verdict that the server returned, so a server replying `{"action": "allow"}` shows up as an allow.